A library's reading-recommendation agent connects to the catalog's tool server, which can search titles and also edit or remove records. The developer added "never edit anything" to the prompt and would prefer a real restriction.

In Claude Managed Agents, the `mcp_toolset` entry that grants an MCP (Model Context Protocol) server's tools supports an allowlist. Set `default_config` to disable everything, then enable chosen tools in `configs`. Here the library's server is declared as `catalog` and reports a tool called `search_titles`:

```json
{
  "type": "mcp_toolset",
  "mcp_server_name": "catalog",
  "default_config": { "enabled": false },
  "configs": [
    { "name": "search_titles", "enabled": true }
  ]
}
```

An MCP `configs` entry takes only `name`, `enabled` and `permission_policy`. The `name` is the bare tool name as the server reports it. There is no `type` field, and the web settings that `web_search` and `web_fetch` accept in the agent toolset are not available here.